**Q: I administer our organization's Anthropic API account. As far as I can tell, web search is just on or off, with no say over which sites get used. Have I got that right?**

That covers only one of three admin settings that Anthropic described on May 7, 2025. Organization-level management is the on/off control: administrators can allow or prohibit web search use at the organization level. Domain allow lists specify which domains Claude can search and retrieve information from, so results come only from approved sources. Domain block lists prevent Claude from accessing certain domains that may contain sensitive, competitive, or inappropriate content for your organization.